**Q: One alert fired, but I found three identical Claude Code sessions on claude.ai. I assumed the routine API would notice duplicate requests?**

It does not deduplicate. The experimental routine fire endpoint, `POST https://api.anthropic.com/v1/claude_code/routines/{routine_id}/fire`, has no idempotency key (a value that would mark repeated requests as the same one). Each successful request creates a new session from the routine, your saved configuration in Claude Code on the web. If your alerting webhook retried the call and each attempt succeeded, you get one session per attempt.

Look at the caller's retry behavior and make sure it stops after a `200 OK`, whose body includes the `claude_code_session_id` of the session it created. The extra sessions have a cost: they draw down the same Claude Code subscription usage as interactive sessions.